A moving company runs a dozen Claude agents, and only two should be able to change quotes in its logistics vendor's system. The vendor's token endpoint verifies which organization sent a token and stops there.

For workload authorization grants in Claude Managed Agents (beta, available by request), that is too broad. A grant is a short-lived JWT identifying an agent and its organization, and checking only its issuer lets every agent in the customer's organization get access. The authorization server has to apply the customer's policy to the calling agent.

The vendor should let each customer apply one policy to all of its agents or narrow access using these claims:

```json
{
  "workspace": "wrkspc_01JwQvzr7rXLA5AGx3HKfFUJ",
  "agent_id": "agent_011CYm1BLqPXpQRk5khsSXrs"
}
```

The moving company could then allow quote changes for two `agent_id` values, or for one `workspace`.